**Overnight batch with JSON schemas: does one compile error kill an item?**

*Hi! We classify support tickets in a nightly batch using Claude structured outputs. I'm worried that if schema compilation is busy for a moment, those tickets just fail.*

A momentary problem doesn't end the request. Two errors can occur before Claude runs on a request with a JSON output schema: a 429 `rate_limit_error` with the code `schema_compilation_rate_limit_exceeded`, when your organization has used its share of compile time, and a 529 `overloaded_error`, when the API is busy compiling schemas. Inside a batch, the API retries the affected request itself. The retries are bounded, though: they continue until the batch expires and no longer. Sending fewer different schemas remains the way to ease pressure on your compile-time share.